The organization level is the ceiling in Claude Enterprise model access settings, which decide model availability and effort limits (caps on computation per response) at two levels: organization and custom role. A custom role grants a subset of the models enabled for the organization. It cannot grant a model that the organization has disabled, and it cannot allow an effort level above the organization's cap for that model. When the feature first becomes available, both levels have every model enabled at its highest effort level, so members see no difference until the settings are adjusted.